**`/v1/organizations/webhooks` in the Admin API**

`/v1/organizations/webhooks` is the Admin API path for managing organization webhook endpoints, the URLs where Anthropic sends events about your Claude API organization. The feature is in beta and uses the `anthropic-beta: webhooks-2026-10-07` header.

| Task | Request |
| --- | --- |
| List | `GET /v1/organizations/webhooks` |
| Create | `POST /v1/organizations/webhooks` |
| Get one | `GET /v1/organizations/webhooks/{webhook_endpoint_id}` |
| Update | `POST /v1/organizations/webhooks/{webhook_endpoint_id}` |
| Delete | `DELETE /v1/organizations/webhooks/{webhook_endpoint_id}` |

An update can change `url`, `name`, `description`, `enabled_events`, or `state`.